**Q: Our log tool has polled the Claude for Government Web Compliance API address for ages. It was getting empty event lists, and now it gets a 410. Should we just keep retrying?**

Retrying won't help, because the error is deliberate. In a breaking change, release 2026.11.24.1 made the old Compliance API address of Claude for Government Web return a `410` error in place of an empty list of events. A SIEM or log tool that still calls that address needs to be moved to the current Compliance API, and the move takes a new key. Plan for two edits in the tool's configuration: point it at the current Compliance API, and replace the old key with the new one.